# How to remove a model from a seat tier in Claude for Government

This procedure is for administrators whose members use Claude Desktop on Claude for Government. A seat tier is assigned to each member by the organization, and the models that a member sees in Claude Desktop come from that tier's **Allowed models**.

1. **Check whether the tier's members run an older app version.** If your agency holds devices on an older version of Claude Desktop, keep allowing the models that those members use today. Newer models can need a newer version of the app, so a newer model may not work as a replacement on those devices.

2. **Change the tier's Allowed models.** Access changes straight away. For members on that tier, the removed model stops working at once.

3. **Tell members to fully quit and reopen Claude Desktop.** The model picker, where members see and switch their model, shows the change only the next time they start the app. Access and the picker therefore update at different moments, which is why a restart should follow every removal.

4. **Have members choose another model.** After the restart, the picker is up to date and members can select a different model from it.

**What members may report.** After a model leaves the tier, Claude Desktop can show **Access denied** or say that a model isn't available to the member. The answer in either case is the same as steps 3 and 4: fully quit the app, open it again, and pick another model.